Until November 30, 2026, AWS GovCloud (US) had not offered the model that Anthropic calls its "most advanced cybersecurity model." Anthropic's announcement on that date changed this, opening the model to verified U.S. public sector security teams through Amazon Bedrock. The model in question is Claude Mythos, and the release that arrived in the region was Claude Mythos 5.2.